**Read and write timing for Claude's memory**

*Memory tool, `claude-opus-5-6`. When does it read, when does it write, and which part do I trigger?*

The first read happens before the task begins. With the memory tool enabled, Claude 4 and later models, `claude-opus-5-6` included, check the memory directory automatically, so no instruction from you is needed to start that check. Writes come during the work: Claude stores what it learns in files under `/memories`. In later conversations it reads those files back and continues the earlier work.

Your part is execution. Since the tool is client-side, each check, save, and read arrives as a request that your application runs against its own storage and answers with a `tool_result` block.